A developer runs a homework-help app on the Claude API and has just switched it to Claude Sonnet 5.6. A few questions that the old model answered now break the screen that displays the reply, because the code reads the content without looking at why the response ended.

Claude Sonnet 5.6 has safety classifiers that can decline requests an earlier model would have answered. Messages API code should therefore test for `stop_reason: "refusal"` first and read the content only afterward. To learn why the request was declined, look at the response's `stop_details` field, which can name a refusal category. The field is spelled `stopDetails` in the Java and PHP SDKs and `StopDetails` in C# and Go. The category also matters for retries: if the app opts in to default fallback, which retries refused requests on another model, the category decides which model gets the retry.